**How to turn on the Anthropic git proxy for a Claude Code self-hosted runner**

These steps apply to self-hosted environments, which are in public beta on Team and Enterprise plans. The Anthropic git proxy lets the runner ask Anthropic to serve git for its sessions.

1. **Check the host against three requirements.** It needs Claude Code v2.1.267 or later, Git 2.32 or later, and `--capacity 1`. Older git ignores the per-session git configuration that the runner sets up for the proxy. Capacity `1` is the default and means one session at a time per runner process, so parallelism comes from more replicas. An unmet capacity or git requirement makes the runner refuse to start.

2. **Pick the user that runs the process.** Use a dedicated user or a container, never your own user. With the proxy on, the runner deletes and replaces that user's global git config at startup and again before each session, and it keeps no backup. Any login or credential helper stored there is lost. Settings written by the `--configure-git` flag survive.

3. **Enable the proxy.** Either add `--use-anthropic-git-proxy` to the runner's command or set `CLAUDE_RUNNER_USE_GIT_PROXY=1` in its environment. In a shell on the runner host, this command starts a runner locked to one account with the proxy on:

```bash
claude self-hosted-runner --environment-secret-file '/etc/claude/environment-secret' --base-dir '<writable-dir>' --lock-to-account '<your-email>' --use-anthropic-git-proxy
```

4. **Confirm the result.** The startup output includes `Registering as opted in to Anthropic-managed git (--use-anthropic-git-proxy)`. After that, Anthropic chooses for each session whether to serve its git. Look for a `[runner:session]` line containing `governed git ACTIVE`, which marks a served session. A session that isn't served fails to start.